An engineer has finished a program that scrapes product pages on Apify and now needs files describing what it outputs. Later, when she adds new output to the code, those files will need updating.

The Apify plugin for Claude includes a skill for this job, `apify-generate-output-schema`. It generates output schemas for an Apify Actor, a serverless cloud program for web scraping, automation and data processing. It produces three files:

```
dataset_schema.json
output_schema.json
key_value_store_schema.json
```

The skill works by analyzing the Actor's source code, so the engineer's own code is what the schemas are generated from. The plugin's listing says to use it when creating or updating Actor output schemas. That covers both of her moments: the first generation now, and the revision after her code changes.